A practice that already has its own cease-and-desist template or enforcement playbook can have Claude follow that document's layout. The condition is that the template or playbook is referenced in the seed documents of the practice profile, the ip-legal plugin's `CLAUDE.md` configuration file. The rule, "read it, match the structure", is one of the context-loading instructions in the `cease-desist` skill of Anthropic's claude-for-legal repository.